**What to check when Claude writes SQL**

Judging SQL that Claude generates from natural language involves several questions. Does it parse and run without errors? Does it choose the right tables, joins, aggregations and groupings? When executed on a test database, does it return the expected data? Does quality hold for multi-table joins, subqueries, window functions and complex aggregations? How does a Haiku model compare with a Sonnet model? "Text to SQL with Claude," a Claude Cookbook guide from September 23, 2024, names these syntax, query semantics, result correctness, handling complex queries and model type, and tests them with Promptfoo, an open source LLM evaluation toolkit.